`ChannelMessage.Read.All` is an optional read scope for the local Microsoft 365 connector in Claude Desktop, and it requires tenant-admin consent. It enables searching Teams messages, including those in 1:1 and group chats, and listing a channel's messages. Until the scope is granted, Teams message search returns an error containing an admin consent link, even for 1:1 and group chats. The standard `Chat.Read` scope still lets Claude list chats with the `teams_list_chats` tool and read their messages with `read_resource`.